**What if some holdings are missing? Will Claude fill in similar positions so the risk analytics can run?**

No. The `/pre-meeting` skill in Claude for Financial Advisors forbids saving a portfolio to the analytics platform if it is built on positions the advisor didn't supply. The skill calls these stand-in holdings and lists them as out of scope. When a position won't resolve on the platform, a proxy for it is never Claude's own pick, and an advisor asking Claude to choose one does not count as the advisor naming it. Any save also needs the advisor's agreement first, and without that agreement the prep document is written without the analytics.